The Zoom plugin is a partner-built Claude plugin in Anthropic's knowledge-work-plugins GitHub repository, made for planning, building and debugging Zoom integrations. Its contact-center skill contains a file, `skills/contact-center/scenarios/high-level-scenarios.md`, that outlines five Zoom Contact Center integration patterns. They are an agent notes app, a web chat campaign launch, mobile chat and video with the native SDK, a campaign-mode channel router, and a Smart Embed CRM integration. Each pattern is given as a goal followed by a numbered flow of steps.